**Q: Self-hosted runner for Claude Code: does `--release-idle-session-min` leave a session alone if a nested subagent is waiting for someone to approve a permission?**

Not since Claude Code 2.1.349 (December 16, 2026). That release changed the self-hosted runner's `--release-idle-session-min` option, which releases idle sessions, to also release a session that waits at a nested subagent's permission prompt. An unanswered prompt from a nested subagent therefore no longer kept the session from being released. Plan for work that hasn't been committed at that point: save uncommitted changes in a `post-session` hook. If your runner uses this option and you have no such hook, add one.